**`PreModelSwitch` and `WorktreeCreate` timeouts (Claude Agent SDK)**

`PreModelSwitch` and `WorktreeCreate` are two Claude Agent SDK hook events where a timed-out callback prevents the action. For `PreModelSwitch`, Claude Code blocks the model switch, on the reasoning that a hook that doesn't answer hasn't approved it; this event's default timeout is 30 seconds. For `WorktreeCreate`, worktree creation fails with an error. A callback on either event that needs longer can be given a higher `timeout`, in seconds, on its `HookMatcher`.